Hugo set his preferred model in his home-directory settings for Claude Code, yet one repository keeps using another model. Oddly, the allow rules from that same file still work there.

Settings precedence explains both observations. Managed settings and the `--settings` flag rank above `.claude/settings.local.json`, which ranks above the project's `.claude/settings.json`, which in turn ranks above `~/.claude/settings.json`. For most single-value keys, such as `model`, Claude Code uses the highest-ranked value, so the project's `model` beats the one in Hugo's home file. Most lists, such as `permissions.allow`, merge across files, which is why his allow rules survive.

To get his model in this repository, Hugo sets `model` in `.claude/settings.local.json`. That value outranks the shared project file, although managed settings or the `--settings` flag would still outrank it.